**Q: Finance asked why the input charge rises on the later steps of our Claude API agent. The tool results are tiny. What else is in there?**

Check the thinking that Claude produced earlier in the same turn. In a tool loop, all the requests up to Claude's full response form one assistant turn. The reasoning from previous requests of that turn stays in the context, and a later request is billed for it as input. By the fourth request, the input includes whatever Claude thought during the first three. This holds on every Claude model. Not every request adds to the pile, since Claude decides anew each time whether to think. Prompt caching is relevant too: thinking blocks get cached with the tool results that follow them.